Kenji is writing a Claude Code skill for his shop's engineering team. One line in the skill's command body mentions a shipping fee of five dollars, and he wants the dollar sign in front of the 5 to be a plain character. So far he has avoided the question by spelling out "five dollars" every time a price comes up.

Skills have an escape for this case. Claude Code 2.1.163 (June 4, 2026) added the `\$` escape syntax, which includes a literal `$` before a digit in command bodies. Kenji puts a backslash in front of the dollar sign:

```
Check that the flat shipping fee is \$5 on every order.
```

With the backslash in place, the line carries a literal `$` followed by the digit 5.